How many sorted emails does it take to automate an inbox? The part-time developer at a beekeeping supply shop assumes the answer is thousands, and has shelved the idea. The owner has only ever filed a few dozen messages into folders such as broken hive parts, shipping questions and beginner advice.

Those folders are enough to start ticket routing with Claude on the Claude API. Claude is a pre-trained model, and it can classify support tickets effectively from just a few dozen labeled examples, meaning tickets already paired with their correct category. Traditional machine learning processes require massive labeled datasets, so choosing Claude significantly reduces the time and cost of preparing data. The developer can treat each filed email and its folder name as one labeled example and move on to writing a classification prompt, with no long tagging project beforehand.